**Q: The user approved access in the browser and got bounced back to my MCP client. What comes back, and what if the `state` value isn't the one I sent?**

A: In the Model Context Protocol (MCP) authorization flow for HTTP-based transports, once the user logs in and consents, the authorization server redirects back to the client with a `code` (the authorization code to exchange for an access token) and the `state` value from the client's authorization request. If the authorization server supports RFC 9207, it also returns `iss`, which identifies the issuer and which the client must validate before exchanging the code.

The client should discard a response whose `state` is missing or different. If you sent `state=af0ifjsldkj` and another value or none comes back, drop that response.